**What happens after you ask Claude something**

You make a request in chat, Cowork, or Claude Code, and it goes to Claude. If the request needs your written steps, format, or checklist, Claude reads them from a skill. To read or act in your tools and data, such as files, a calendar, or an issue tracker, Claude calls a connector, which is a connection to that service's MCP server. Both can come in one package, a plugin, though that wrapper is optional.